**Decision guide: picking an AI agent use case with the 2026 State of AI Agents Report**

The 2026 State of AI Agents Report, published on claude.com, offers several tests for deciding where to deploy AI agents. Each question below draws on its survey findings and arguments.

1. **Does the agent amplify expert judgment or remove low-value work?** The report recommends prioritizing use cases that do one or the other. Data analysis is its example of the first kind and process automation of the second. A project that simply digitizes an existing manual process is what it advises against.

2. **Have other organizations found the task impactful?** Beyond coding, data analysis and report generation was rated among the most impactful agentic tasks by 60% of respondents and by 65% of enterprises. Internal process automation followed at 48% overall and 52% among enterprises.

3. **Will this deployment prepare the way for riskier ones?** According to the report, research and reporting is a high-leverage starting point because it reaches every function and level of an organization. Success there lets an organization establish governance frameworks, build internal expertise and show return on investment (ROI), which accelerates adoption for higher-stakes uses like financial planning or supply chain decisions.

4. **Does the function make results measurable?** The report calls four functions ideal proving grounds: software development, customer service, marketing and sales, and supply chain, logistics and operations. They share high-volume repetitive work, a need for fast iteration cycles, and clear performance metrics that make ROI measurable. Between 44% and 57% of respondents expected the biggest impact in each, a close range that the report reads as multiple viable entry points rather than one dominant use case.